The `age` encryption tool, version 1.4.0 or later, decrypts the database backup during a self-hosted Claude Managed Agents restore. It uses the backup key that you created when you backed up the database. The load commands begin the decryption like this:

```bash
age -d -i cma-backup.agekey cma_server-<old-version>.dump.age
```

Replace `cma-backup.agekey` with the path of your backup key and `cma_server-<old-version>.dump.age` with the path of your backup. In the full load commands, the output is piped to `pg_restore`.